**Why a Claude Desktop user sees both Box entries**

When a Claude Desktop user on third-party inference receives both `Box-macOS` and `Box-Windows`, a possible cause is group membership: anyone placed in both operating-system groups, or in neither, is given the two entries. The fix is to put the person in the one group matching the system they use. The Mac group's policy picks `Box-macOS`, the Windows group's policy picks `Box-Windows`, and both policies list whatever other servers their members need. Admins set this up with per-group permission policies.